Whenever a colleague's skill gets stuck, the plugin administrator at a retail chain asks for a screenshot of the banner over chat. He has a folder full of them and no overall picture of which items passed, which carry a warning, and which are blocked.

He can look for himself. On the Claude Enterprise plan, skill and plugin security scanning checks new versions of skills and plugins for signs of misuse, and people who manage the organization's plugins also see the results in **Organization settings**. There are two places to check:

- the **Inventory** tab or the **Plugins** page, at `https://claude.ai/admin-settings/skills?tab=inventory`
- **Requests**, at `https://claude.ai/admin-settings/skills?tab=requests`

One label on the **Inventory** tab isn't a scan result: while scanning is on, plugins from Anthropic and partner catalogs are marked **Not scanned**, because the organization's scan doesn't cover them.